The head of IT at a dental-supply wholesaler is an administrator on the company's self-hosted Claude Managed Agents server. She signs in as herself, sets up an agent to review stock levels every evening, and expects it to reach everything that she can reach.

It won't. A scheduled deployment, which starts a new agent session at each set time, takes its access from the credential that created it. Created with a person's sign-in, its runs act as that person with only the default access of the `user` role, and being an administrator doesn't raise that access.

If the evening review really needs an administrator's access, she can create the scheduled deployment with the server API key. Those runs have an administrator's access, and they continue even after the key is replaced.